**Sending less thinking without breaking the rest**

Label the thinking of four assistant turns A, B, C and D, oldest first, in a conversation on Claude Opus 5.5, whose thinking blocks are validated against the history sent. Resending C and D passes, as does A and B, or B and C. Resending A and D does not. If a compaction block is present, removal from the front starts at the oldest thinking after it, and neighboring blocks in a single turn are treated as one unit. The Claude API's preserved-thinking check accepts a contiguous window and nothing else.